**In what order does a streamed Claude response arrive?**

Four stages occur in every stream from the Claude Messages API. First comes a shell of the `Message` object, whose `content` is still `[]`. Next come the content blocks. Then the stream reports changes to the top-level fields of the final `Message`, and it can do so more than once. One closing event ends it. The opening stage is the `message_start` event, the top-level updates are `message_delta` events, and the closing event is `message_stop`.